`thinking:` is an argument that Anthropic PHP SDK code can simply omit for Claude Opus 5.5, Claude Opus 5.6 and Claude Sonnet 5.6, because thinking is always on for them. Sending `['type' => 'adaptive']` is equivalent to omitting it. Two other values fail with a 400: a thinking budget, and `['type' => 'disabled']`, which is rejected at every effort level.

```php
$message = $client->messages->create(
    model: 'claude-opus-5-6',
    maxTokens: 16000,
    // no thinking: argument; thinking is always on
    messages: [['role' => 'user', 'content' => 'Name three uses of PHP generators.']],
);
```